**Q: What fields does Claude need to know about my function, and how do I give it more than one?**

A tool definition for the Claude Messages API is an object with `"name"`, `"description"` and `"input_schema"`. The schema has `"type": "object"`, a `"properties"` object in which each argument gets a `"type"` and a `"description"`, and a `"required"` list. A calculator tool in Python looks like this:

```python
tools = [
    {
        "name": "calculator",
        "description": "Adds two number",
        "input_schema": {
            "type": "object",
            "properties": {
                "num1": {"type": "number", "description": "first number to add"},
                "num2": {"type": "number", "description": "second number to add"},
            },
            "required": ["num1", "num2"],
        },
    },
]
```

To offer several tools, add more definitions to the same list. You then pass that list as the `tools` parameter of the request, for example `tools=tools` in the Anthropic Python SDK's `client.messages.create`.